Zero data retention, abbreviated ZDR, is a data handling status for which Claude Platform data residency is eligible. The eligibility covers requests to `/v1/messages` that include `inference_geo`, the parameter that sets whether inference runs only in the US (`"us"`) or in any available geography (`"global"`). It comes with one qualification: restrictions apply to Covered Models. A developer relying on ZDR together with `inference_geo` therefore needs to check whether the chosen model is one of the Covered Models.